A florist wholesaler fixed the settings on its main server and assumed a forgotten backup machine with stale settings would simply sit idle. That machine is part of the Docker Compose setup that lets Claude Enterprise check stem inventory, with a certificate the wholesaler supplied.

It won't sit idle. On a Claude Enterprise MCP tunnel install with your own server certificate, an added host (one added from the first host) whose `.env` holds a wrong tunnel domain or ID still takes calls and fails them. Correct `TUNNEL_DOMAIN` or `TUNNEL_ID` in that host's `.env`. If the ID is new, also store a connect token from the correct tunnel there, in `data/connect-token`.

Then apply the change on every host whose `.env` or token changed. Do this one host at a time, and test the tunnel with a tool call afterward.